A tech lead reports that automated reviews stopped on one of his repositories while other teams still get theirs. Grace, the organization's administrator, needs to know whether the feature was switched off or the repository was dropped. The Claude Compliance API (`GET /v1/compliance/activities`) tracks Claude Code Review with five activity types, selectable through `activity_types[]`.

`claude_code_review_config_updated` records the configuration being enabled or disabled for an organization. `claude_code_review_repository_added` and `claude_code_review_repository_removed` record a repository entering or leaving the org-level configuration, and `claude_code_review_repository_updated` records a change to a repository's configuration. `claude_code_review_promo_enrolled` records an admin enrolling the organization in a promotion, for example by claiming promotional credits. With a single repository affected, Grace starts with the removed and updated types.